A hobbyist named Felix wants a frame with curved corners around the reading-list panel he draws in Claude Code. He typed `'rounded'` for the style, and the frame vanished entirely.

Felix is writing a Claude Code mod, a plugin that returns a tree of elements from a `ui.render` hook. A border goes around a `Box` element through its `borderStyle` prop, which has ten recognized names: `'single'`, `'double'`, `'round'`, `'bold'`, `'singleDouble'`, `'doubleSingle'`, `'classic'`, `'arrow'`, `'dashed'`, and `'quote'`. A `Box` whose `borderStyle` names anything else, such as `'rounded'`, draws with no border.

The name he needs is two letters shorter:

```js
borderStyle: 'round'
```

In the terminal, this draws thin lines with rounded corners. When a border goes missing from a `Box`, the spelling of `borderStyle` is worth checking against the ten names.